A machine learning lead is comparing models for an assistant that has to carry out many small actions in sequence. Some candidates trigger actions constantly and others never trigger them, so he looks for how another team judged the same trade-off.

n8n evaluated multiple models for its AI Workflow Builder, in which the model assembles an automation through function calls that add, connect and configure nodes. According to the Claude customer case study on n8n, Claude performed best for precise instruction following. Other models either over-relied on function calls or ignored them entirely. Claude sat in what the n8n team called a "sweet spot": it consistently followed instructions while using tools as intended.

This is n8n's own finding for its own product. The case study does not name the versions compared, though it says n8n's prompts were later heavily tailored to Claude Sonnet 4.5.